The `anthropic-skills` and `claude-ai` namespaces were restricted in Claude Code 2.1.282: skill folders, command files and workflow commands in either namespace stopped loading. A plugin with one of those names still loaded, but when its names tied with synced skills, the synced skills won. Claude Code 2.1.283 reverted the reservation of `claude-ai`, and skills, commands and workflows with that name load again.